Signing in with Claude, the beta option that lets people sign up for a connector developer's product with their Claude account, shares a limited set of details: the user identifier (`sub`), the email address and the name. The product never receives the credentials that the person uses to sign in to Claude. When a sign-in asks only for those three details, the person's approval doesn't allow the OAuth app to use Claude on their behalf, and it doesn't allow the app to bill them.